Each way of authenticating Claude Desktop on 3P (third-party inference) for Amazon Bedrock has its own label in the in-app configuration window. A named AWS profile appears as **Cloud vendor profile**, and in-app AWS sign-in appears as **Interactive sign-in**. A credential helper is **Helper script**, a bearer token is **Static API key**, and sign-in through the organization's identity provider is **Identity provider sign-in (OIDC)**. These five labels are options of the **Credential kind** field in the **Bedrock credentials** card.